Popularity, price, rating, and proximity are four ways to narrow a set of live entertainment events. A person choosing among concerts or festivals might care most about cost, or about which event is nearby. The Claude marketplace listing for Fever Event Discovery names exactly these four criteria as the filters that the plugin can apply to events.